A marketing agency's admin forbade `api.example.com` for an entire Slack workspace. A week later, Claude still reaches that host from the campaigns channel.

Nothing is broken. In Claude Tag (API in beta, for Claude Enterprise organizations), a Bundle holds domain entries that allow or block hosts, and Bundles attach at different scopes. In an environment that Anthropic hosts, Agent Proxy checks the channel's Bundles before the workspace's Bundles and stops at the first level with a match. A Bundle attached to the campaigns channel allows `api.example.com`, so the request goes through and the workspace's block entry is never consulted.

A block in a wider Bundle is therefore no guarantee that the host is unreachable from every channel. To close this gap, the admin finds the channel-level allow entry and removes it, for example with `DELETE /domains/{domain_id}` under `https://api.anthropic.com/v1/organizations/claude_tag/bundles/{bundle_id}`.